**Welcome note for an engineer joining a Claude API project**

Before your first pull request, it helps to know how our calls to the Claude API are pinned to a version. A request header named `anthropic-version` picks the version, and API requests must carry it:

```
anthropic-version: 2026-10-21
```

You will find that line in any script that builds raw HTTP requests. You will not find it in services built on Anthropic's client SDK, and its absence there is not a bug, since the SDK attaches the header itself.

The value is a date because dates are the version names. Three exist so far. The API first shipped as `2023-01-01`, the next version was `2023-06-01`, and the most recent is `2026-10-21`. Anthropic's advice is to run the latest one whenever possible.

Holding a version steady buys a specific promise. The input parameters we send and the output parameters we read stay in place for as long as we remain on that version. Anthropic can still extend it with new optional inputs and extra values in the output, so an unfamiliar value in a response is no cause for alarm. If our code uses the API the way the reference documents it, Anthropic generally will not break it.

One exception to "use the latest" matters if you work on Amazon Bedrock. Version `2026-10-21` arrived there for Claude 4.7 and later models. A service that calls an earlier Claude model on Bedrock stays on whichever API version it uses today, so check the model before you touch that service's version.